The install name identifies one install of an MCP tunnel in Claude Enterprise, and Helm commands use `mcp-tunnel` unless an install has another name. When you change the tunnel's certificate option, the second install, which carries the new option, gets another install name. Use that name in each step and command for the second install. Also work in a new directory, so that the first install's files aren't overwritten.